Moving a single job and following what it pushes is allowed, and so is offering one or two specific moves, naming whatever still misses its date afterwards, and presenting a result as checked with those checks written out. Re-optimising the whole day is ruled out, along with plant-wide load balancing, sequencing all jobs over all cells, and calling anything optimal. This boundary on reschedule proposals comes from `reschedule-scope.md`, a reference file of the daily-production-report skill in Anthropic's Claude for Manufacturing plugin.